**Retention off, no confirmation: what happens to the request**

Two conditions together make Amazon Bedrock turn away calls to Claude Opus 5.6. First, data retention is switched off for the account. Second, neither Anthropic nor AWS has confirmed that the account may use the model with zero data retention. A developer in this position can enable the 30-day retention that the model requires. The procedure is on the model's own card, which is reached from AWS's list of Anthropic model cards.